**Q: Before I commit to a design, what doesn't work with Resumable Messages on Claude Models on Google Cloud (Google managed)?**

Plan around two gaps. The first is batch prediction: a request that runs inside a Google Cloud batch prediction job receives no resumption token (the value used to continue a turn that stopped early), and it isn't allowed to send one either. The second is message threads. They're missing on this platform altogether, whether or not a request enables Resumable Messages. The feature itself is supported there in beta, under the header `resumption-2026-10-08`, so a design that depends on pausing and continuing a turn has to use requests outside batch prediction jobs and can't rely on threads.